**Showing text and tool status in one stream**

You may want live text from the Claude Agent SDK, interrupted by a label like `[Using Read...]` when a tool call opens and "done" when its block closes. One variable is enough to coordinate this: switch it on at a `tool_use` start, hold back text while it's on, and switch it off at `content_block_stop`. The TypeScript version below calls the variable `inTool`, and Python code would call it `in_tool`.

```typescript
import { query } from "@anthropic-ai/claude-agent-sdk";

let inTool = false;

for await (const message of query({
  prompt: "Find all TODO comments in the codebase",
  options: {
    includePartialMessages: true,
    allowedTools: ["Read", "Bash", "Grep"]
  }
})) {
  if (message.type === "stream_event") {
    const event = message.event;
    if (event.type === "content_block_start") {
      if (event.content_block.type === "tool_use") {
        process.stdout.write(`\n[Using ${event.content_block.name}...]`);
        inTool = true;
      }
    } else if (event.type === "content_block_delta") {
      if (event.delta.type === "text_delta" && !inTool) {
        process.stdout.write(event.delta.text);
      }
    } else if (event.type === "content_block_stop") {
      if (inTool) {
        console.log(" done");
        inTool = false;
      }
    }
  }
}
```